A new systems administrator at a university inherits a device policy for Claude Desktop. One line in it, `betaFeaturesEnabled`, seems meant to let staff try unfinished functionality early, and he wonders whether to copy it into the cleaned-up policy that he is writing.

The history of the key argues against copying it. `betaFeaturesEnabled`, described as "Allow beta features", was a Claude Desktop managed configuration key that was added and deprecated in the same release, v1.14271.0 (2026-06-18). It was therefore already deprecated in the first version that carried it, and a new policy should not be built on it.

The deprecation named only that key. The same release also added two others: the boolean `chatAdvancedFileAnalysisEnabled` for advanced file analysis and the integer `inferenceSessionLifetimeSec` for the sign-in session lifetime.